**Translating an MCP tunnel deployment between Compose and Helm**

Engineers who try an MCP tunnel with Compose and later read the Helm chart meet the same components under other labels. MCP tunnels on Claude Platform are in research preview and need requested access. The table lines up two components of a deployment that uses programmatic access, the mode in which credentials are provisioned for you.

| Component | In Compose | In Helm |
| --- | --- | --- |
| Proxy (Anthropic's routing component) | service `mcp-proxy` | container `mcp-proxy`, values under `gateway.config.*` |
| Setup component | `setup` service, a Compose profile | setup Job, a pre-install hook |

The proxy's image is also named `mcp-proxy`, yet inside the container its configuration lives at `/etc/mcp-gateway/config.yaml`. Treat `mcp-gateway` and `mcp-proxy` as synonyms for one component.

The setup component needs no image of its own, because the `setup` binary is packaged in `mcp-proxy`. You may hear it called the setup hook, setup binary or setup CLI. It runs alongside the tunnel stack (the proxy plus the cloudflared connector) and also offers `renew-cert`.

Under either label, its provisioning work is the same:

1. It authenticates to the Tunnels API through Workload Identity Federation.
2. It retrieves the tunnel token.
3. It creates a CA and a server certificate locally.
4. It registers that CA with Anthropic.

Nobody has to copy a long-lived secret by hand, which is the reason to pick this mode. The prerequisite applies in both tools: a federation rule carrying the `workspace:manage_tunnels` scope must exist, because programmatic access depends on it.